**Why `PATH` and `ANTHROPIC_API_KEY` can vanish from the agent subprocess**

Adding one custom variable can drop the inherited ones, `PATH` and `ANTHROPIC_API_KEY` among them, in a TypeScript application built on the Claude Agent SDK. The reason is that TypeScript's `env` option is a full replacement for the subprocess environment. Starting the object with `...process.env` carries the inherited values over. Python code lists only its additions, because the Python Agent SDK layers `env` over what the process inherited.

```typescript
declare const configDir: string;

const options = {
  env: {
    ...process.env,
    CLAUDE_CONFIG_DIR: configDir,
  },
};
```